# The values of a project tag key in the Claude Admin API

A project tag key can carry a list of values, and the Claude Admin API reads that list through the List Project Tag Values endpoint:

```
GET /v1/organizations/apps/project_tag_keys/{project_tag_key_id}/values
```

This endpoint is part of the Admin API for project tags, which is in beta and open to eligible Claude Enterprise organizations.

The path names one tag key. Its `project_tag_key_id` segment is a string holding the key's ID, and such IDs carry the prefix `tkey_`.

Two top-level fields come back. The first, `data`, is an array of `BetaProjectTagValue` objects for the current page. The second, `next_page`, is an opaque cursor string that points to the following page, or `null` once no results remain.

Ordering follows the lower-case form of each value. A list holding `Zurich`, `berlin` and `Austin` is therefore returned as `Austin`, `berlin`, `Zurich`, because the comparison is made between `austin`, `berlin` and `zurich`.

An example `200` response, with placeholder content, shows the shape of an item:

```json
{
  "data": [
    {
      "archived_at": "2019-12-27T18:11:19.117Z",
      "created_at": "2019-12-27T18:11:19.117Z",
      "project_tag_key_id": "project_tag_key_id",
      "type": "project_tag_value",
      "value": "value"
    }
  ],
  "next_page": "next_page"
}
```

The item has five fields: the timestamps `archived_at` and `created_at`, the `project_tag_key_id`, a `type` set to `"project_tag_value"`, and the `value` itself.